**Roles delivered as a list of objects to a Claude apps gateway**

Some identity providers send roles as a list of objects, for instance one entry per application. The Claude apps gateway can pull group names out of such a list with a JSONPath expression like `$.user_authorization[?@.resource_id=='<id>'].permissions[*].name`. The expression belongs in `oidc.groups_jsonpath`, which takes the place of `oidc.groups_claim` in `gateway.yaml`. Check versions before adding it: a gateway older than v2.1.331 will not boot with that key, so upgrade each replica to v2.1.331 or later first.